**`$.ui.open` and `$.ui.close` in a Claude Code mod**

`$.ui.open` is the call a Claude Code mod makes to open a pane, which is a sidebar beside the transcript in a wide fullscreen terminal or a framed region above the prompt otherwise. The mod picks an `id`, and that `id` becomes the pane's name. The mod's `ui.render` hook checks for it, and `$.ui.close` takes it to close the pane. The open call rejects when another mod already has a pane open under the same `id`.

```javascript
await $.ui.open({ id: 'hello-tabs', title: 'Hello tabs', focus: true })

await $.ui.close({ id: 'hello-tabs' })
```